**Q: Only six people asked for Claude access. When we launch our AI use policy, should I just invite those six?**

No, invite every staff member you have a seat for. If your policy says "use our account, not personal ones," that rule means nothing to someone who was never invited to the organization's Claude account. Check your numbers before sending anything, though, because on Claude Team and Enterprise plans an invitation occupies a seat as soon as it is sent, not when it is accepted. The count appears as Total seats under Organization settings > Organization and access. If staff outnumber seats, invite in waves while keeping the policy in force for the whole organization.